**Installation settings in the Claude Enterprise Plugins API**

A Plugin owned by an organization carries installation settings, the records that say which members the Plugin is for. The Plugins API reads them through the List Plugin Installation Settings endpoint:

```
GET /v1/organizations/plugins/{plugin_id}/installation_settings
```

The path parameter `plugin_id` is the Plugin's ID, which begins with `plugin_`. Settings come back ordered by creation time, with the most recently created one at the top.

Two kinds of record can appear. One is the Plugin's own organization-wide setting; the others are the settings that individual RBAC Groups hold for it. The organization-wide record is not always present. For as long as the Plugin inherits the default of its marketplace, it has no organization-wide setting of its own, and the list leaves that entry out.

Each record states its value in the `installation_preference` field. Four values are named: `required`, `auto_install`, `available` and `not_available`. The set is open, because a value that the API does not yet name is passed back exactly as it was stored.

Ownership decides whether the endpoint applies at all. A Plugin that belongs to a member is described by shares, not by installation settings, so asking this path about a member-owned Plugin produces a 404.

The type of organization matters too. Only Claude Enterprise organizations have the Plugins API. Claude Platform (Claude Console) organizations cannot use it, and neither can organizations that have HIPAA readiness enabled.